Repairing a rejected header row for a TRES Finance bulk transaction upload means replacing programmatic keys with display names. For example, `hash` becomes `Transaction Hash`, `type` becomes `Financial Action`, `third_party` becomes `Participating Wallet`, and `wallet_address` becomes `Organizational Wallet`. These four pairs are the examples given in `tres-upload-tx-header-validation`, a skill that belongs to the TRES Finance plugin for Claude Code.